**Q: I changed a skill's visibility in Claude Code's `/skills` menu, then checked `~/.claude/settings.json` and saw nothing new. Where did the change get saved?**

Look in `.claude/settings.local.json`, the local settings file. The `/skills` menu writes there, not to your user settings, and it records the choice under the `skillOverrides` key, which maps skill names to visibility values. After turning off a skill named `deploy`, the entry has this shape:

```json
{
  "skillOverrides": {
    "deploy": "off"
  }
}
```

The local file is only where the menu writes. `skillOverrides` itself is allowed in any settings file, so you can also add it by hand to `~/.claude/settings.json` or the project's `.claude/settings.json`.